**`GET /v1/organizations/plugins/{plugin_id}/versions/{version}` for scan results**

`GET /v1/organizations/plugins/{plugin_id}/versions/{version}` looks up a single plugin version in the Claude Enterprise Plugins API, and it is how you see the `content_scan` of a waiting version, one that is stored while the served version stays unchanged pending its scan. Fetching the plugin object will not help with that, because the `content_scan` there describes the served version and no other.